A Python script that cached Claude prompts before an SDK upgrade may stop working afterward if it reaches the feature through the beta path. Outdated sample code can have the same effect. The correct call has no beta prefix:

```python
client.messages.create(**params)
```

The line to look for and replace is `client.beta.prompt_caching.messages.create(**params)`, and the error that points to it is `AttributeError: 'Beta' object has no attribute 'prompt_caching'`.